**Q: I was under the impression that it's one tool call per user request. If a request to the Claude API needs two tools, do I have to split it into two prompts myself?**

You don't. With a conversation loop that handles tool calls, Claude can explain what it needs to do and then make the calls in sequence for a single user request. The Python reminder example in the Claude Academy course "Building with the Claude API", which names no model version, shows this. The user asks for a doctor's appointment reminder 177 days after January 1, 2050. Claude describes its plan, uses the `add_duration_to_datetime` tool to arrive at June 27, 2050, and then calls `set_reminder`, which prints "Setting the following reminder for 2050-06-27T00:00:00: Doctor's appointment".